**The removal commands for MCP tunnels all say `mcp-tunnel`, but we named our install something else and deploy with Kustomize. Do I still copy them as written?**

Adapt them first. When you remove one install of a Claude Enterprise MCP tunnel stack, these conventions apply unless a step says otherwise:

- On Helm, commands use `values.yaml` and the name `mcp-tunnel`.
- On Docker Compose, you run commands in the install's deployment directory.
- An install with a different install name uses that name wherever `mcp-tunnel` appears in its steps and commands.
- Argo CD and `kubectl apply`, which includes Kustomize, follow the Helm instructions wherever the tool has no instructions of its own.

In your case, take the Helm steps, substitute your install name, and use the `kubectl apply` variant where one exists.